# Worked example: two errors on the way to a first Claude Tag DM

Priya wants to message Claude Tag, the `@Claude` app in her company's Slack workspace, in a one-to-one direct message (DM). She selects **Connect Claude account**, and claude.ai opens a page titled **Can't access this organization**:

> You don't have access to this organization or it doesn't meet the requirements for Claude for Slack. Contact your organization admin to request access.

**First diagnosis.** The connect link points claude.ai at the Claude organization linked to her workspace. Most often this page means the account signed in on that browser isn't a member of it. Priya reads the line after **Signed in as** and finds her personal address. She selects **Sign in with a different account**, signs in with her work account, and selects **Connect Claude account** in Slack again. Had the line already shown her work address, she would have asked her Claude admin to check her membership in the organization before selecting the button again.

With the account connected, she sends a request and Claude replies:

> I couldn't find a Claude Code environment for your account. Set one up at claude.ai/code and try again.

**Second diagnosis.** One-to-one DMs run on her own claude.ai account rather than the organization's setup, which explains why this reply appears in the DM and not in channels. It is usually a short-lived lookup failure, so she doesn't create anything. She mentions Claude again, and the request goes through.

**If the retry had failed.** A repeating error suggests that the environment her account is set to use is no longer available, which she would check at `claude.ai/code`. A session-start failure that mentions an environment in a channel is a separate case and goes to her Claude admin.